A developer studying Anthropic's anthropics/k12-teacher-skills repository wants to know what is supposed to happen first when a teacher asks for a short math check, before any reply appears. In the `k12-check-for-understanding` skill, that is Step 0, called Route, and it is done silently.

Step 0 settles two things. The first is the subject. For a math request, reading `references/math.md` is mandatory: the skill calls designing items without it a critical failure and describes the file as the skill instructions for the turn. The second is the connector. Claude checks whether Learning Commons Knowledge Graph tools, such as `find_standard_statement`, are available. That connector gives Claude access to academic standards, and its presence decides how Step 2, grounding in the standard, proceeds. The tools are not a requirement, since the skill states that it works fully without them.